Viewing a very long log file or source file through Claude's text editor tool raises the question of where the content gets cut off. As of July 28, 2025, developers on the Claude Platform could control that truncation length with an optional parameter, `max_characters`. The tool version that introduced it, and that also fixed some issues from earlier versions, is `text_editor_20250728`.